A Managed Agent or the Messages API is the right tool for verifying an MCP tunnel on Claude Platform (research preview). A direct probe such as `curl https://<proxy>:8080` doesn't serve that purpose. The proxy listens for plaintext WebSocket (WS) connections, with TLS taking place inside the WS stream, so the curl command ends in `wrong version number`, and that result is expected.